**To be extra safe, I want self-hosted Claude Managed Agents to refresh gateway tokens really early. Any downside to a large margin?**

There is: a margin that is too large makes the server reject your tokens. With `inference.provider: gateway` and `inference.credentials.supplier: oauth_exchange`, the margin is `inference.credentials.renew_before` (`CMA_INFERENCE__CREDENTIALS__RENEW_BEFORE`), which defaults to `90s`. The server stops using a cached token this long before the token expires and gets another one for the next model call.

The same value acts as a minimum validity, because the server refuses any token that is valid for less than `renew_before`. If your tokens last five minutes and you set a ten-minute margin, every token is refused. Keep the value below your tokens' lifetime.